**Q: We're a small team just starting out. Do we need automated monitoring to set behavior baselines for our agents, or can we write them down ourselves?**

You can write them down. In Anthropic's Zero Trust for AI agents guide, the entry-level Foundation tier for baselines is manual. You document each agent's intended capabilities and access patterns, define the boundaries that should trigger alerts, and review and update those definitions as the agent's functions evolve.

Automation arrives at the Enterprise tier, which the guide says most organizations should aim for. There you deploy monitoring that observes agent behavior and establishes statistical baselines, identifying typical tool usage patterns, access frequencies and data volumes.